# Design note: a client wrapper for Add Workspace To Service Account

This note records how an internal tool should wrap `POST /v1/organizations/service_accounts/{service_account_id}/workspaces`, the Claude API beta organization method that adds a service account to a workspace with a chosen `workspace_role`.

**Headers.** The wrapper exposes `anthropic-version` and `anthropic-beta` as settings and requires neither, because both are optional on this method. The first is typed as a string. The second is typed as an array of AnthropicBeta values.

**Archived resources.** Two inputs cannot succeed. If the workspace is archived, the API answers with HTTP 400. If the service account is archived, it cannot be added and the request is rejected. The wrapper's error messages should point the operator to both possibilities.

**Error codes.** Method-specific codes are found at `error.details.error_code` in the response body. For this method the code is `sandbox_egress_restricted`, paired with HTTP status 403. The wrapper passes it to the caller unchanged. It also needs a fallback branch, since the general HTTP errors can come back from any method.

**Parsing the result.** Success returns a `BetaServiceAccountWorkspaceMember` object. The field `created_by_actor_id` identifies the actor who created the membership by tagged ID. The parser must accept both prefixes, `user_...` and `svac_...`, and must tolerate null, because the field's type is string or null. The `implicit` field needs the same care: it is a boolean or null.